Asking an organization admin for an Admin API key would take days at a municipal library consortium, and its developer needs `/v1/organizations/webhooks` today. His current `org:admin` OAuth token is bound to a workspace other than the Default Workspace, so those endpoints are closed to it.

A token bound to no workspace can use them. The `ant` CLI issues one when he logs in under a new profile, requests `org:admin` with no other scope, and names the base URL:

```bash
ant profile list   # note the active profile, marked *
ant auth login --profile org-wide --scope "org:admin" --base-url https://api.anthropic.com
unset ANTHROPIC_BASE_URL   # otherwise a proxy or gateway named there gets the admin token
unset ANTHROPIC_API_KEY    # an API key would take precedence
export ANTHROPIC_AUTH_TOKEN=$(ant auth print-credentials --profile org-wide --access-token)
```

The token is short-lived and doesn't work on the Messages API. When finished, he unsets `ANTHROPIC_AUTH_TOKEN`, reactivates the earlier profile with `ant profile activate`, and restores `ANTHROPIC_BASE_URL` if it was set.